Priya teaches a community writing workshop and wants to recommend something to students who ask how to judge AI-assisted drafts. Before pointing them anywhere, she needs to know what they would come away able to do.

The Description and Discernment lesson of Claude Academy's "AI Fluency for Creative Work" course states three outcomes. By the end, learners can describe their practice across what they make, how they make it, and how they work. They can convert those descriptions into explicit standards for evaluating work, whether that work is their own or an AI's. And they can test those standards against their own past work. Because the standards apply to both kinds of work, a student of Priya's could use one set of criteria for a chapter written by hand and for a passage an AI produced.